**A schema that can't be compiled right now**

A structured outputs request to the Claude API can fail because its JSON output schema cannot be compiled at present, and the advice is to try again later. The same status also appears when the API is under temporary overload, which heavy traffic from all users combined can bring on. That status is 529, and its error type is `overloaded_error`.